**Controlling who can clear a failed Code Review**

When Code Review ends with an Important finding still open, the Claude Approvals classifier `claude/code_review` reads `fail`. Closing the Important findings can change that answer to `pass`, and an organization gets to choose whose closing has that effect. It makes the choice by naming those people in its policy, under the `findings` lists. This setting belongs to Claude Approvals, which Team and Enterprise organizations can use in public beta.